**What goes in the `{id}` slot for a Claude Tag Slack workspace?**

*"Quick one: `GET /v1/organizations/claude_tag/slack_workspaces/{id}`. Is `{id}` a number? The workspace name?"*

Neither. On the Claude API's beta Get Slack Workspace endpoint, the `id` path parameter is a string, the workspace's identifier, and it begins with the prefix `slws_`. A value that doesn't start with `slws_` is not the identifier this endpoint expects.

Keep it apart from the other ID you'll see in the response. The documented example response has a top-level `id` and also a nested `slack` object holding a `workspace_id` field. For the URL path, go by the `slws_` prefix.